**Reusing an existing repository index**

Organizations with a large codebase may already operate code search or a RAG index for it. Claude Code can draw on that existing system, sending it queries in place of opening files one by one. The connection is made by exposing the index as an MCP tool through an MCP server. The approach presumes that such an index is already running over the repository.